A missing connection does not stop a portfolio review in Claude for Financial Advisors. At the outset Claude is instructed to list the systems it will draw on, identify relevant systems that are unconnected, offer in one line to connect one, and then continue with whatever is available. The unconnected list covers only systems that Claude searched for and found no tools for, so an advisor's statement that something isn't connected does not put it there. A provider that the advisor has said they don't have is not brought up a second time. These rules come from Anthropic's `portfolio-rebalance-review` skill.